The Virtual Agent iOS reference map belongs to the Zoom plugin, a partner-built Claude plugin for planning, building and debugging Zoom integrations, kept in Anthropic's knowledge-work-plugins repository. Among its "Observed Sample Patterns" is a comparison of the two language variants of the Zoom Virtual Agent iOS samples: "Objective-C and Swift variants expose equivalent bridge behavior." The map records this as something observed in the samples.